**Prerequisites for Inference hooks setup**

Inference hooks setup, for Claude Enterprise organizations, has two prerequisites. The first is the `organization:manage` permission in claude.ai. The **Owner** and **Primary owner** roles hold it, and the **Admin** role does not. The second is an endpoint for the AI security server, the service that returns allow or deny verdicts. It must accept verdict requests at an `https://` URL on port 443, run on a publicly routable host, and be reachable without redirects.